**Does PR Steward touch draft pull requests?**

*My drafts are messy on purpose, and I thought drafts were always skipped.*

They aren't always skipped. PR Steward, the agent for GitHub pull requests you open, has an **Include your draft PRs** toggle. It's available when you select **Customize** under **PR Steward** in **Settings > Code** on claude.ai, and it's on until you turn it off.

With the toggle on, PR Steward works on your drafts in two situations. The first is a repository that an Owner set to include drafts. The second is a repository that an Owner set to **Manual**, when someone asks for PR Steward on the draft.

Turn the toggle off, and PR Steward doesn't start on your drafts in either situation.